The Admin API's enrollments endpoint for Claude Academy, Anthropic's site of courses on using Claude, suits three jobs: showing completed courses in a learning management system, matching completed courses with your own list of teams or departments, and recognizing members who earn a badge. It serves Claude Enterprise organizations that don't have HIPAA readiness enabled. Someone who only wants to see the organization's report, without writing code, should use **Org reports** in Claude Academy instead.